`webhook-id` is an HTTP header that every Claude Managed Agents webhook delivery carries. Its value is the same as the top-level `id` in the JSON payload, so a delivery whose body has the event ID below has that same string in its `webhook-id` header.

```json
{ "type": "event", "id": "whe_9d5c1f7e..." }
```

The payload is abridged here. The match is with the outer `id`, not with the deprecated `data.id` nested inside the `data` object.